Before launching a math-homework hint service, a developer plans to benchmark many Claude models, each at several levels of thoroughness and cost, and wants the cloud with the broadest field of candidates for direct requests.

The levels come from the effort parameter, set as `output_config.effort` on a Messages API request. Its impact varies by task type, so evaluating on real hints is the right step. The number of models listed for effort through the Messages API differs by platform:

| Cloud platform | Models |
| --- | --- |
| Claude Models on Google Cloud (Anthropic managed) | 18 |
| Claude Models on Google Cloud (Google managed) | 18 |
| Microsoft Foundry (hosted on Anthropic) | 18 |
| Amazon Bedrock (bedrock-runtime) | 17 |
| Claude Platform on AWS | 15 |
| Amazon Bedrock | 11 |
| Microsoft Foundry (hosted on Azure) | 7 |

Any of the first three gives the widest benchmark, and bedrock-runtime is the widest option on AWS.